An organization admin who wants to manage Claude Platform API keys from automation, instead of working by hand in the Claude Console, has programmatic endpoints for the job. A script can list keys or look up a single key. These operations belong to the Admin API, under the names List API Keys and Retrieve API Key. The two kinds of key have separate purposes: a Developer API key calls Claude, while an Admin API key manages an organization.